Finding which member a personal plugin marketplace belongs to means reading that member's User ID, held in the string `user_id` inside a nested `user` object. For marketplaces the organization owns, a nested `organization` object exists instead, with no attributes listed in its schema. Both objects sit under `owner`, the read-only attribute on items of the `anthropic_beta_plugin_marketplaces` data source in the Anthropic Terraform provider that names the organization or member the marketplace belongs to.